Fast mode for Claude delivers up to 2.5x higher output tokens per second at premium pricing. Per million tokens, Claude Fable 5.2 and Claude Mythos 5.2 cost $16 for input and $80 for output. Claude Opus 5.6 and Claude Opus 5.5 cost $8 and $40. Claude Opus 5 costs $10 and $50, and fast mode is in research preview for that model. The prices, in USD, hold across the full context window, including requests with more than 200k input tokens.